**Recording and phone scopes in the Zoom plugin's authorization-patterns reference**

The Zoom plugin's authorization-patterns reference, in anthropics/knowledge-work-plugins, gives scopes (token permissions) for four recording and phone operations that user-level OAuth can perform. Each also has an admin scope for Server-to-Server (S2S) OAuth.

| Operation | User scope | Admin scope (S2S) |
|---|---|---|
| List own recordings | `recording:read` | `recording:read:admin` |
| Delete own recording | `recording:write` | `recording:write:admin` |
| Access own phone | `phone:read` | `phone:read:admin` |
| Manage phone settings | `phone:write` | `phone:write:admin` |